`<example 1>` in the `EXAMPLES` string of Anthropic's Python customer support agent for the Claude API shows a guardrail in action. A guardrail is a rule about what the assistant should or should not do. The customer asks Acme Insurance about commercial insurance. The sample reply politely says it is not offered, points to car and electric car insurance, and asks whether the customer wants to know more.

```text
<example 1>
H: Hi, do you offer commercial insurance for small businesses?

A: Ah! Unfortunately, we don't offer commercial insurance at this time.
However, we do provide a range of personal insurance products including car insurance and electric car insurance.
Would you like to know more about these offerings?
</example 1>
```